For overflow traffic, a contract-bidding assistant sends requests to Claude Opus 5 or Claude Fable 5, while most sessions start on Claude Opus 5.5. The team wants to know how much earlier reasoning survives on the overflow models.

On Claude Platform that depends on whose thinking blocks (reasoning from previous turns, resent with the history) the destination model reads. Claude Opus 5 reads blocks only from itself and from Claude Opus 4.8, Sonnet 5, Haiku 4.5, and earlier Opus, Sonnet, and Haiku models. Claude Fable 5 and Claude Mythos 5 read blocks only from each other, Claude Mythos Preview, Claude Opus 5, and those same earlier models.

Claude Opus 5.5 appears in neither list, so both overflow targets answer without its reasoning. The API drops those blocks for that request, raising no error. As long as the code leaves them in the history, Claude Opus 5.5 reads them again afterward.